One element literally absent from a product is enough to mean no literal infringement of a given US patent claim, since infringement requires the accused product to practice every element of at least one claim. A claim chart that omits an element could therefore miss the deciding point, and Claude is instructed to skip none. The principle is the all-elements rule, as set out in `fto-triage`, the freedom-to-operate triage skill in Anthropic's ip-legal plugin.